A university lab's systems administrator wants trace data from only a couple of the organization's workspaces to reach the lab's collector.

The Anthropic Terraform provider (public beta) handles this in the `workspaces` argument of `anthropic_beta_telemetry_destination`, the resource for an OpenTelemetry destination. It has three optional nested attributes: `all`, `exclude` and `include`. Both `exclude` and `include` take `workspace_ids`, a set of at most 100 workspace IDs of the form `wrkspc_...`, and the order of the IDs does not count. He lists his workspaces under `include`:

```terraform
resource "anthropic_beta_telemetry_destination" "example_beta_telemetry_destination" {
  endpoint_url = "https://gateway.example.com"
  workspaces   = { include = { workspace_ids = ["wrkspc_..."] } }
}
```

The two lists behave in opposite ways when they hold no IDs. Without IDs, `include` covers no workspace, while `exclude` covers all of them.